Everything inside a `provider "anthropic"` block is copied into Terraform's plan files. That makes the block suitable for arguments like `profile`, which only names a credential, and unsuitable for the credential itself. When configuring the Anthropic Terraform provider for the Claude API, never write an API key or a token there. Use an `ant auth login` profile at a terminal, or Workload Identity Federation in automation.